Suppose you update a Claude Code plugin outside the `/plugin` panel while a session is open, and the session behaves as it did before. The open session is still using the plugins it loaded when it started or when it last reloaded. The same applies to installing, enabling, or disabling a plugin outside that panel. You have two ways to apply the change: begin a new session, or type `/reload-plugins` in the current one.